The token scope for setting encryption keys or buckets on Claude Models on Google Cloud (Google managed) depends on the target. For one user profile, the access token needs `user:developer` or `workspace:developer` in place of `org:admin`, and the request is `POST /v1/user_profiles/{user_profile_id}/providers/google/data_controls`, which does not sit under `/v1/organizations`. For a project, the token needs `org:admin`, and the request is `POST /v1/organizations/providers/google/projects/{project_number}/data_controls`. Both are Admin API sensitive actions, requests that change where data is stored or how it is protected.